Tickets at a parking-payments app arrive with an agent-written report attached: summary, evidence, risks and more. Engineers glance at the assigned label and move on. The developer fears that trimming the report will make the labels less accurate.

Anthropic tested this on an earlier model, using a small bug-report triage agent with the same model and tools under three final-answer instructions, three runs each. A memo with six headed sections cost $1.40 USD per run. The two-line original cost $0.57 USD, and a one-line version cost $0.49 USD. All three were 78% to 85% correct, within run-to-run noise of each other.

Format moved the cost far more than the accuracy. The developer should rewrite the Claude agent's final-answer instruction to request only what engineers read, here the label on one line.